Claude Fable 5.2 is the frontier model among the newest Claude models Anthropic measured, the highest in both cost and capability. It fits two situations on the Claude Platform. One is work that involves demanding reasoning or long-horizon agentic tasks. The other is a workload where your evals on the newest Claude Opus model still fall short after you have raised its effort level. Fable 5.2 has data retention requirements, so check them first.